**Choosing Haiku 5.5 when Claude comes through a cloud provider**

Ben works on a retail company's backend, and his employer provides Claude Code through Bedrock. A friend at another firm mentioned using Haiku 5.5, but when Ben last looked through the models that he could choose, it wasn't there.

The place to look is `/model`, the Claude Code command for choosing a model. Claude Code 2.1.339 (December 7, 2026) added Haiku 5.5 to `/model` on Bedrock, Vertex and Foundry. Ben first checks his installed version:

```bash
claude --version
```

If it is older than 2.1.339, he updates. He then types `/model` in a session and selects Haiku 5.5. A developer whose company uses Vertex or Foundry follows the same steps, because the release covered all three providers.